Five business days is the fallback period after which an RFQ (request for quotation) with no customer reply goes stale at a plant that has configured nothing, and Claude must present it as the default rather than as a figure the plant chose. The fallback exists so that an unconfigured plant's inquiries still surface instead of joining the unbid book. Two settings take precedence over it: the plant profile's "RFQ stale after" line, and above that `MFG_RFQ_STALE_DAYS`. This order comes from the `customer-inquiry-intake` skill in the Claude for Manufacturing plugin.